**Session archive as a way a run can end**

A session archive can end a workflow run in Claude Managed Agents (beta), something that no client-sent event does. Workflow runs are background executions of programs that the agent writes. When an archive succeeds, each open run ends with this result:

```json
{"type": "stopped"}
```

The archive request might instead return 400 while a run is open, possibly with `error.details.error_code` set to `"workflow_run_open"`.